# Three assumptions to test in a managed Claude Desktop deployment

An administrator's view of a device and Claude Desktop's behavior on it can differ. These three cases involve SSH remote sessions, and two of them depend on the app version.

**"We manage these devices, so downloads are restricted by default."**
The `remoteFileDownloads` key sets which files users can download from an SSH host or a WSL Code session. When it is unset, Claude Desktop looks for signs of an administrator, such as a profile or policy in a managed location. If it finds none, the result is `all` in version 6.6395.0 or later and `limited` in earlier versions, no matter who owns the device. Devices where users applied the configuration locally fall in this group, as do devices that received the local configuration file from a script. Setting the key to `limited` closes the gap.

**"We can list the downloaded files afterwards."**
No such list exists in Claude Desktop's logs or telemetry. What remains is `ssh.log` in the device's logs directory. It names the hosts that the app connects to and, under `all`, records how large each copy was and how long it took.

**"Once our profile is installed, a device stays on it unless someone signs in elsewhere."**
One group of devices is an exception: those that used the Enterprise Admin Console before the profile arrived and whose user never signed out afterwards. At its first launch on Claude Desktop 2.37337.0 or later, such a device goes back to the console's configuration silently, without a fresh sign-in, even when the stored sign-in has expired. The profile's SSH keys then stop applying. The prevention is `disableDeploymentModeChooser`, added to the profile ahead of the update. `forceLoginOrgUUID` helps only against organizations that it leaves out.